A plant that already runs a SharePoint or BI dashboard ends up with two separate things side by side: its existing dashboard, and a set of pages held in the user's Claude account. Nothing flows from the second into the first, since those pages never write into a SharePoint or BI dashboard. The pages in the Claude account are the live dashboards of the Claude for Manufacturing plugin, which belong to the plugin itself and are described in its file `live-dashboard.md`.